A later Claude API request can only be compared with an earlier one if a fingerprint of the earlier request was saved under its response `id`. That lightweight fingerprint is not created by default; requests that have not opted in leave none behind. To keep cache diagnostics (the prompt cache miss comparison feature) working across a whole conversation, every turn should opt in, which means adding the `diagnostics` object to each request.